**Q: Deploying the Modal demo seems circular to me: the app wants a webhook secret, but I can't register the webhook until I have a URL. What's the order?**

The claude-quickstarts Modal demo starts with a placeholder. From the `modal` directory, create the Modal secret and deploy:

```sh
modal secret create self-hosted-sandboxes-secrets \
    ANTHROPIC_WEBHOOK_SECRET=placeholder \
    ANTHROPIC_ENVIRONMENT_ID='env_...' \
    ANTHROPIC_ENVIRONMENT_KEY='sk-ant-oat...'
modal deploy modal_sandbox_webhook.py
```

The deploy prints a `*.modal.run` URL. Register it in the Console (Manage -> Webhooks) for the event `session.status_run_started`, in the same workspace as the environment. The Console issues a `whsec_...` secret. Re-create the Modal secret with that value, using `--force`:

```sh
modal secret create self-hosted-sandboxes-secrets \
    ANTHROPIC_WEBHOOK_SECRET='whsec_...' \
    ANTHROPIC_ENVIRONMENT_ID='env_...' \
    ANTHROPIC_ENVIRONMENT_KEY='sk-ant-oat...' \
    --force
```